Leftover placeholders, missing seed documents and an inaccurate `*Active modules:*` line are the three problems Claude is told to catch at the end of setup in Anthropic's corporate-legal plugin. A skipped or vague answer that left a placeholder means repeating the question. A live module without a seed document, such as a prior issues memo for M&A, means noting the gap and requesting one for when the user has it. The modules line at the top of the plugin config must match precisely what is switched on. The cold-start-interview skill in the claude-for-legal repository calls this the "Practice Profile quality check".